Giving hotline support specialists what they need at the moment they need it, without storing anything and without Claude ever reading what the survivor writes, is the goal of a tool that RAINN's CTO wants to build next. Answers would come from the organization's own information database in response to a specialist's question. William Bondurant pointed to the Claude plugin in Excel, Word or PowerPoint as the model for this proposed real-time search sidebar at the Rape, Abuse & Incest National Network.